`power-bi-performance-diagnostics` is the skill for slow reports in the Power BI Skills - Automations.app plugin, found in the Claude marketplace. Its listed purpose has two parts. The first is diagnosing Power BI report slowness with Performance Analyzer. The second is distinguishing among four kinds of bottleneck: visual, DAX, model, and source.